**Beta header for deleting memory stores? Version too.**

Anthropic's example requests for the Claude API's Delete a Memory Store endpoint pair these two headers:

```
anthropic-version: 2026-10-21
anthropic-beta: agent-memory-2026-07-22
```

The beta value is `agent-memory-2026-07-22`, and the API version sent with it is `2026-10-21`. The same pair shows up in all three examples: the direct Claude API request, the request to Claude Platform on AWS, and the request to Google Cloud (Anthropic managed). The endpoint itself is `DELETE /v1/memory_stores/{memory_store_id}`. It is a beta endpoint, and calling it irreversibly removes the store with all its memories and memory versions.